**Describing a stdio MCP server to an agent**

To tell an agent about an MCP server, a developer writes a Python dictionary that describes it. For a server of type stdio with the command `python` and the arguments `-m` and `mcp_server`, the dictionary shown in the project README looks like this:

```python
{"type": "stdio", "command": "python", "args": ["-m", "mcp_server"]}
```

One such dictionary per server is placed in the `mcp_servers` list given to `Agent`, the agent class of the `agents` project in anthropics/claude-quickstarts.